**One batch payload for the Claude API, AWS and Google Cloud**

Moving the example batch between the Claude API, Claude Platform on AWS and Google Cloud (Anthropic managed) involves no edit to its JSON. All three versions submit a single request labeled `my-custom-id-1`, which sends the user message "Hello, world" to `claude-opus-5-5` with `max_tokens` set to 1024:

```json
{"requests": [{"custom_id": "my-custom-id-1", "params": {"max_tokens": 1024, "messages": [{"content": "Hello, world", "role": "user"}], "model": "claude-opus-5-5"}}]}
```

That payload is the `requests` body of the Create a Message Batch call.